**We keep data in our own bucket with Anthropic. Is there a webhook for when the bucket has a problem, and can I trigger one on demand?**

There are two events, and no test event to trigger. Claude API organization webhooks (beta) cover customer-owned storage buckets, which the Admin API calls External Storage:

- `external_storage.failed`: a bucket fails Anthropic's daily check.
- `external_storage.recovered`: the bucket passes a check again after Anthropic sent `external_storage.failed`.

The daily check is the only thing that starts these events. Since it runs once a day, an event can reach you a day or more after the change in your bucket. List both types in the endpoint's `enabled_events` to receive them.